Amazon Bedrock, Amazon Bedrock (bedrock-runtime), and Claude Platform on AWS all support context editing, the Claude feature that selectively clears tool results and thinking blocks from conversation history before the prompt reaches Claude. On each of these three Amazon-side platforms the feature is offered through the Messages API, covers all models, and has beta status. The required beta header is `context-management-2025-06-27`.